**Welcome note for a developer joining a Claude Haiku 5.5 project**

Hi Tomás,

Before you open the repository, here is the background on the model we call. Claude Haiku 5.5 came out on October 7, 2026. We picked it because our service sorts a very large number of product photos and captions and has to answer quickly. Anthropic built this model for that kind of high-volume, latency-sensitive work: classification, routing, extraction and subagent tasks. Its comparative latency rating is Fastest in the current lineup, but treat that as relative, since prompt length, output length and thinking effort all change what you will measure.

The model reads text and images and writes text only. Both of its cutoffs, the training data cutoff and the reliable knowledge cutoff, are June 2026.

You will see three ID strings in our configuration. On the Claude API the ID is `claude-haiku-5-5`, and the same unprefixed string works on Microsoft Foundry, Claude Platform on AWS, and Claude Models on Google Cloud in both its Google managed and Anthropic managed forms. Amazon Bedrock is the exception: it uses `anthropic.claude-haiku-5-5`, and Amazon Bedrock (bedrock-runtime) uses `global.anthropic.claude-haiku-5-5`. Claude Platform on AWS takes no prefix even though its name mentions AWS.

One trap concerns saved conversations. Claude Haiku 5.5 supports adaptive thinking, in which the model chooses how much to think and the effort parameter steers that choice. The thinking blocks it returns are tied to the account that produced them and work only there or in a linked account, so don't expect blocks recorded under one account to work in an unrelated one.

See you Monday,
Ines